**Questions and Answers: Spreadsheet Files from the `diligence-grid` Agent**

*Why does a document-review agent worry about spreadsheets?*
The `diligence-grid` managed-agent template in anthropics/claude-for-legal regards virtual data room documents, including contracts, board minutes, side letters and counterparty uploads, as untrusted. A counterparty's contract can carry strings aimed at the reviewer or at the downstream toolchain. Four-tier isolation is meant to keep the Write hand and the MCP hand away from the documents, but the grid still quotes them verbatim.

*What can such a string do?*
According to the README, Excel and Google Sheets will execute some strings as formulas when the deal team opens the file, and counterparty-uploaded contracts routinely contain them. `=HYPERLINK(...)` can exfiltrate data, and `=cmd|...` triggers DDE on older Excel. The sources CSV carries more of this risk because verbatim quotes are attacker-controlled.

*What is the defense?*
`grid-writer`, the worker that writes the files, inspects the first character of each value, quote, location, document name and column label. When that character is `=`, `+`, `-`, `@`, a tab or a carriage return, the cell is prefixed with one apostrophe before being written. The README calls this defense "mandatory, not optional."

*Does the agent produce an Excel workbook?*
It does not. The cookbook ships CSVs only, because shipping xlsx from the headless agent would require a trusted runtime and a macro surface that the cookbook deliberately does not assume.

*Who builds the `.xlsx` file?*
The deploying team builds it with Claude in Excel, openpyxl, or Google Sheets via the Sheets API. The structure is defined in `corporate-legal/skills/tabular-review/references/excel-output.md`: hidden `_source` columns, cell comments that show the quote on hover, state-based fills, a `Verified` dropdown per column, and `_schema` and `_summary` sheets.